**My understanding is that the NightVision plugin for Claude goes past explaining a finding and also helps me confirm it and fix it. Is that correct?**

That's correct. The NightVision plugin's Scan Triage skill, the one that interprets security scan results, constructs curl commands for validating findings. It also suggests remediations for the issues found, including SQL injection, XSS, SSRF and more. Validation commands and suggested fixes come alongside the skill's other work, which includes pinpointing vulnerable code with Code Traceback annotations. The direct command for the skill is `/scan-triage`.